The grading loop behind `user.define_outcome` in Claude Managed Agents has two actors. The harness scores each iteration of the agent's work against the rubric that the developer supplied, and the agent revises its work until it passes. How many iterations are allowed is controlled by `max_iterations`, an optional field on the event. Leaving it out gives the default of 3, and the largest accepted value is 20.

```python
"max_iterations": 5,  # optional; default 3, max 20
```